How long should a wind-tunnel booking assistant pause when Claude asks for two minutes, asks for an hour, or names no duration? And what if Claude also requests a calendar lookup in that response?

With async tools on the Messages API, Claude pauses by calling the `wait` tool, and the call can carry a `timeout_seconds` input. The application does the holding. Anthropic's Python loop computes the limit from the response's `tool_use` blocks, `calls`:

```python
MAX_WAIT_SECONDS = 600
limit = 0
if all(call.name == "wait" for call in calls):
    timeouts = [call.input.get("timeout_seconds") for call in calls]
    limit = min([MAX_WAIT_SECONDS, *(t for t in timeouts if isinstance(t, int))])
```

A request for 120 seconds gives 120, one for 3600 is capped at 600, and missing or non-integer values are ignored, leaving 600. A hold happens only when every call is `wait`. With the calendar lookup present, the limit stays 0 and all calls, `wait` included, are answered right away.